**Is OpenTelemetry tracing only for the newest Claude models?**

*We still run `claude-sonnet-4-6` in production.*

No, `claude-sonnet-4-6` is supported. OpenTelemetry tracing on Claude Platform supports these 20 models:

- **Fable:** `claude-fable-5-2`, `claude-fable-5-1`, `claude-fable-5`
- **Mythos:** `claude-mythos-5-2`, `claude-mythos-5-1`, `claude-mythos-5`, `claude-mythos-preview`
- **Opus:** `claude-opus-5-6`, `claude-opus-5-5`, `claude-opus-5`, `claude-opus-4-8`, `claude-opus-4-7`, `claude-opus-4-6`, `claude-opus-4-5-20251101`
- **Sonnet:** `claude-sonnet-5-6`, `claude-sonnet-5-5`, `claude-sonnet-5`, `claude-sonnet-4-6`
- **Haiku:** `claude-haiku-5-5`, `claude-haiku-4-5-20251001`

Two of the IDs carry a date suffix, `claude-opus-4-5-20251101` and `claude-haiku-4-5-20251001`, so compare the full ID in your code against the list.